The network team at a manufacturing firm has set up a Private Service Connect endpoint for Google Cloud's Agent Platform. Aiko, who maintains the Claude apps gateway, has been asked to make its model traffic use that endpoint in place of the standard one.

On a `vertex` upstream, which is the `gateway.yaml` entry that sends model requests to Google Cloud's Agent Platform, the `base_url` field overrides the aiplatform endpoint. Aiko sets it to the Private Service Connect address:

```yaml
upstreams:
  - provider: vertex
    region: us-east5
    project_id: example-prod
    auth: {}
    base_url: https://us-east5-aiplatform-<endpoint-name>.p.googleapis.com/v1
```

She substitutes the name of her endpoint for `<endpoint-name>`. Because the gateway reads `gateway.yaml` only once, at startup, the new address applies after she restarts it with `claude gateway --config /path/to/gateway.yaml`.